**Q: Aren't Cowork plugins just bundles of skills under a different name?**

Skills are only one of the possible ingredients. A Cowork plugin can hold any combination of these components:

- **Skills** are reusable instructions that teach Claude a workflow.
- **Connectors** are MCP servers that give Claude access to an external service.
- **Agents** are specialized subagents that Claude can delegate to.
- **Hooks** are scripts that run at defined points in a session.

Since any mix is allowed, one plugin might ship only skills while another pairs a connector with an agent. After installing, open the plugin to see what it provides: skills and agents appear as tabs, and connectors and hooks have their own pages.